**Q: I've been asking every developer to export a variable in their shell profile to stop Claude Code telemetry, and half of them forget. Is there a central way to do this?**

Yes. Put `DISABLE_TELEMETRY` in the `env` block of your managed settings, the settings your organization deploys to developers, so nobody's shell setup matters:

```json
{
  "env": {
    "DISABLE_TELEMETRY": "1"
  }
}
```

How you deliver it matters. Server-managed settings, which come from the claude.ai console or a gateway, don't reach every session, because some sessions skip them and can go on sending telemetry. To switch telemetry off on developers' machines, send the same variable out through MDM or a managed settings file (`managed-settings.json`) as well.